The Cyber Verification Program is an Anthropic access program that can be combined with Enterprise Frontier Safeguards (EFS). Not every program can: some Anthropic access programs are incompatible with EFS, which is in beta on Claude Platform on AWS. For that reason, tell your Anthropic account team or Anthropic support which programs your organizations use when you are getting EFS access.